Imagine one job paging through Claude Enterprise members' effective limits while another approves increase requests for the same organization. Their calls add up against one shared count, because every one of the eight Spend Limits API endpoints falls under the same per-organization cap. If the jobs together send more than 60 requests in a minute, the requests over that rate limit come back as 429 Too Many Requests.